**Every tool call in my app needs a person's approval, so I'm looping by hand in Go. What happens in what order on each pass?**

One iteration of a manual tool loop with the Claude Go SDK runs in this sequence:

1. Call `client.Messages.New` with the history and the tools.
2. Append `resp.ToParam()` to `messages`.
3. Print the text blocks.
4. `continue` if the stop reason is `pause_turn`, which means a server-side tool hit its iteration limit.
5. `break` unless the stop reason is `tool_use`, since any other stop can cut a tool call off.
6. Run the tool calls.
7. Append their results as a user message.

Your approval prompt belongs at step 6, before a tool executes. Async tools also require a manual loop, but they follow a different pattern from this one.